**Q: Slack's connected in my claude.ai account. How do I use it in a chat, and what can I ask?**

In the conversation, select **+** at the lower left of the message box, select **Connectors**, and turn on **Slack**. Then ask about something discussed in your workspace, for example:

* "What did the team decide about the launch date in #product-planning last week?"
* "Find the thread about the vendor contract renewal and summarize it."

Claude searches the workspace's channels, direct messages, and files, and it answers from what it finds. The Slack connector is available on Team and Enterprise plans.